The Java and PHP SDKs agree on two of the four field names for creating a customer-linked Enterprise Frontier Safeguards (EFS) workspace through the Claude Platform Admin API, and they differ on the other two by the case of one letter.

| Admin API | Java | PHP |
| --- | --- | --- |
| `safeguards_storage` | `safeguardsStorage` | `safeguardsStorage` |
| `transcripts_storage` | `transcriptsStorage` | `transcriptsStorage` |
| `user_profile_id` | `userProfileId` | `userProfileID` |
| `external_key_id` | `externalKeyId` | `externalKeyID` |